**Q: I've been using "data residency" and "data retention" interchangeably for the Claude API. A colleague says they're different. Are they?**

Your colleague is right: one is about place and the other is about time.

For a Claude Console organization, the kind used for building with the Claude API, data residency determines two locations, namely where inference runs and where data is stored. Data retention concerns how long Anthropic keeps data, and zero data retention falls under that topic.

A question starting with "where," such as where a request gets processed, is a residency question. One starting with "how long" is a retention question. The Claude Platform docs treat them on separate pages, titled "Data residency" and "API and data retention."